**Measuring how much of what was retrieved is relevant**

"Of the chunks we retrieved, how many were correct?" The Claude Cookbook's retrieval augmented generation (RAG) guide answers this question by counting the chunks that are both retrieved and correct, then dividing by the total number retrieved: |Retrieved ∩ Correct| / |Retrieved|. If a query returns three chunks and one belongs to the correct set, the result is 1/3. Lots of irrelevant chunks push the number down, and an efficient retriever with few false positives keeps it high. This retrieval metric is Precision.